**Is there a Workato plugin for Claude, or do I need to wire it up myself?**

There is one. Workato appears in the plugins section of the Claude marketplace, at claude.com/marketplace/plugins/workato, and it can be added to Claude from that page through the "Add to Claude" link, which opens in a new tab. The listing introduces the plugin with the tagline "Automate workflows and connect your business apps." Behind the plugin is Workato's enterprise automation platform, which the listing names as the means by which the plugin's automation and integration work is carried out.